Five phases make up the workflow for taking cloud infrastructure from Google Cloud Platform to Amazon Web Services in one claude.com marketplace plugin. Work starts at Discover, continues to Clarify, then to Design, then to Estimate, and ends at Execute. This structured sequence belongs to the Migration to AWS plugin, whose identifier is migration-to-aws.